# Product surfaces in `BetaAnalyticsUsageCostProductFilter`

The Claude platform's beta organization Analytics API uses the type `BetaAnalyticsUsageCostProductFilter` to name publicly documented product surfaces. Several of its values carry attribution rules, so a product's activity does not always appear under that product's name.

The value `claude_tag` stands for Claude Tag, the Claude product in Slack. The value `science` stands for Claude Science. Use of the Claude Science plugin in chat and Cowork can instead be reported under `chat`, `cowork` or `chat_cowork_unified`, so `science` does not necessarily include that plugin use.

Chat and Cowork unified is the name for Cowork's features inside claude.ai chat, and its value is `chat_cowork_unified`. When a member has it turned on, that member's chat and Cowork usage is reported under `chat_cowork_unified` instead of `chat` or `cowork`. The API accepts the value as a filter only where Chat and Cowork unified is available.

Claude Meetings has the most detailed rule. The value `claude_meetings` covers work that Claude Meetings runs for the organization rather than for a user account. Part of that work is reported under `claude_code` instead, and this includes work from before the organization's reports began to show `claude_meetings`. Other Claude Meetings usage is reported as a member's own usage and does not appear under `claude_meetings`. Claude using a member's connectors in a meeting is one example of usage that belongs to the member.